Five parts of a set of brand guidelines receive their own High, Medium or Low rating when the guidelines follow the template of Tribe AI's Brand Voice plugin for Claude Cowork: Voice Attributes, Messaging Framework, Tone Matrix, Terminology and Language Patterns. A rating does not stand alone. It is accompanied by a stated basis, meaning why that level was given, and by a count of the sources that support it. The template collects these ratings in a table headed "Confidence Scores".